**How the browser use tool differs from the computer use tool**

The browser use tool lets Claude navigate webpages, read them, and interact with them in a browser that the developer runs. The computer use tool has a different target: it controls desktop computer environments with the Messages API. Both are Claude Platform tools, and the distinction is the environment being operated, webpages in a browser for the first and a desktop for the second.